**Q: Sorting tweets into positive and negative seems trivial. I figured I'd give Claude a one-line instruction and be done. Is there a catch?**

Sarcasm is the catch. Take this tweet: "Yeah, sure, that was the best movie I've seen since 'Plan 9 from Outer Space'". On the surface it reads as praise, since it says "best movie". It is actually sarcastic and negative, because Plan 9 from Outer Space is famously terrible.

Tweets like that are a corner case, meaning a tricky input where the obvious reading is wrong. The way to handle them is to add examples to your prompt. A sample sarcastic tweet, paired with the label "Negative" as its ideal output, shows Claude exactly how to respond.